**Exported a user's Claude for M365 data before reimaging their PC. It's just chat logs, so a shared folder is fine?**

It is more than chat logs, so treat the export folder as a secret. An export of a user's Claude for M365 add-in data copies local storage, which means it holds sign-in credentials alongside the conversation text.

Removing the local storage folder from the export does not fully clean it either. The export also contains the connector tokens from `claude-mcp-gateways`, the store that holds tokens for connectors your deployment configures and the user has authorized, and those remain after local storage is deleted.

The credentials in the export do not save the user a step: a rebuilt machine has to sign in again regardless.